# Worked example: compiling a Claude Agent SDK for TypeScript app with Bun

A developer ships a task-tracking agent as one executable built with `bun build --compile`. The SDK has spawned a native Claude Code binary since 0.2.113, and in a compiled build an imported file sits in the executable's virtual filesystem. Version 0.3.144 added the `@anthropic-ai/claude-agent-sdk/extract` export for this case. There are three steps: import the platform native binary as a file, copy it out, and give the result to the SDK.

```ts
import { extractFromBunfs } from '@anthropic-ai/claude-agent-sdk/extract';
// Placeholder: use the path of the native binary for your platform
import binPath from '<platform native binary>' with { type: 'file' };

const options = {
  pathToClaudeCodeExecutable: extractFromBunfs(binPath),
};
```

The app also displays the agent's tasks, so it needs types for the Task tools. Version 0.2.141 exported input and output types for all four from the `sdk-tools` entry point and added them to the `ToolInputSchemas` and `ToolOutputSchemas` unions.

```ts
import type {
  TaskCreateInput, TaskCreateOutput,
  TaskGetInput, TaskGetOutput,
  TaskUpdateInput, TaskUpdateOutput,
  TaskListInput, TaskListOutput,
} from '@anthropic-ai/claude-agent-sdk/sdk-tools';
```

One dependency question remains. Version 0.3.143 moved `@anthropic-ai/sdk` and `@modelcontextprotocol/sdk` out of `dependencies` and into `peerDependencies`. This developer installs with bun, which adds both packages automatically, as npm and pnpm also do. Runtime behavior did not change, because both libraries are bundled. A teammate who checks out the project with yarn classic should add the two packages explicitly so that TypeScript can resolve all the types.